**Choosing where to get structured JSON: Claude API or Claude Agent SDK**

If the job needs an agent to use tools over several turns, including custom tools it calls during execution, and then hand back validated JSON, use structured outputs in the Claude Agent SDK through `outputFormat` (TypeScript) or `output_format` (Python). Finding TODO comments with Grep and looking up git blame with Bash is such a job. When the request is a single turn and involves no tool use, you can call the Claude API directly with API Structured Outputs.